After a merger, a platform architect named Hana inherits a set of APIs that do not follow her company's design rules. Correcting each one by hand would take a long time, and the partners who build on these APIs also need published documentation to read.

Both jobs appear in the Claude marketplace listing for Swagger. The listing states that Swagger can automatically standardize and fix non-compliant APIs, which matches her backlog of inherited APIs that break the rules. It also states that Swagger can create, manage and publish documentation portals and API definitions, which covers what her partners need to read.

Hana would do this work through natural conversation, the way the listing says users work with their APIs and documentation in Swagger. These capabilities are the listing's own claims about the product.